**How to connect a Zoom user in a browser demo of the Team Chat API**

For browser demos, the Team Chat OAuth setup example in the Zoom plugin (a partner-built Claude plugin in the anthropics/knowledge-work-plugins repository) recommends an in-app web flow. The entire OAuth sequence stays inside your app, which avoids mistakes from copying and pasting values by hand.

1. Put a **Connect Zoom User** button in your UI for the user to click.
2. Have your backend return the authorize URL, `https://zoom.us/oauth/authorize`, with a generated `state` value. Your callback checks this value later.
3. Redirect the browser to the Zoom consent screen.
4. In the callback route, validate `state`, then exchange the `code` that arrived at your redirect URL at `https://zoom.us/oauth/token`.
5. On the callback page, save the token in app storage and redirect back to the app.

The exchange in step 4 runs on the server side. The example gives it as Node-style pseudo-code:

```js
// POST https://zoom.us/oauth/token
// grant_type=authorization_code&code=...&redirect_uri=...
// Authorization: Basic base64(client_id:client_secret)
```

The request is a POST carrying three parameters: `grant_type` set to `authorization_code`, the `code`, and the `redirect_uri`. Its `Authorization` header uses the Basic scheme, with the client ID and client secret joined by a colon and base64-encoded.

Where step 5 stores the token depends on what you are building. The example suggests localStorage for a demo. For production, it names a server session or a database.